# Decision Guide: One Agent or Several?

Anthropic's guide "Building Effective AI Agents," in its chapter on common architecture patterns, gives criteria for choosing between a single agent (one AI model working in a loop with tools) and a multi-agent system (several specialized agents working together).

**Is the path to the answer unclear at the outset?** A single agent excels here. The guide reasons that a solution cannot be predetermined when nobody knows how many steps it will take or which obstacles will appear.

**Must the answer be perfect on the first try, 100% of the time?** The guide advises against a single agent in that case and points to a multi-agent architecture for complex problems or the highest accuracy. It adds a check before scaling: consider whether giving the single agent specialized skills would reach the accuracy target more efficiently.

**Does the task fit one of three multi-agent cases?**
1. The problem is open-ended, its steps are hard to predict, and the work must be free to pivot or follow tangential connections.
2. The expertise required would overwhelm a generalist agent. The guide cites research showing that single agents fall off sharply with two or more distractor domains.
3. The query is broad and pursues several independent directions at once, where parallel processing brings substantial gains.

**Does the business value cover the cost?** Multi-agent systems consume tokens rapidly and add proportional complexity in architecture and operating cost. Effort should scale with the request, so that a simple query does not set off an expensive multi-agent workflow.

**If the answer is still multi-agent,** the guide says to define the goal clearly, build the simplest solution that meets the requirements, and design for modularity and scalability from the beginning.